Every November, the head of customer care at an electronics retailer hires seasonal staff to survive the rush. She would like an automated alternative but fears it could alter prices or force shoppers off the phone.

Anthropic's Enterprise AI Transformation Guide for Retail says an AI-powered customer service pilot builds operational confidence for two reasons. It handles informational queries without touching transactions, inventory or pricing systems. Customers also choose to engage with it rather than having their channels replaced.

The value the guide claims matches her seasonal problem: systems scale during Black Friday and holiday peaks without adding temporary headcount. It also says service teams reduce call volume for routine inquiries while providing 24/7 availability and instant responses, and that representatives focus on complex, high-value interactions. In this pilot, complex issues still route to human agents.